Every Monday, Yuki at a publishing house prepares a summary for her manager of the integrations that people have asked for in the company's Anthropic organization. She has been copying them out one by one and wants a small Python job to gather them.

The beta resource `client.beta.organization.connector_requests` in the Anthropic Python SDK reads an organization's connector requests. `list(**params)` sends GET /v1/organizations/connector_requests and returns a `SyncPageCursor[BetaConnectorRequest]`, a page of requests. To look at one, Yuki calls `retrieve(directory_connector_id, **params)`, which sends GET /v1/organizations/connector_requests/{directory_connector_id} and returns a `BetaConnectorRequest`. The identifier deserves attention: a request is looked up by `directory_connector_id`.

```python
# client is an Anthropic Python SDK client
requests_page = client.beta.organization.connector_requests.list()
one = client.beta.organization.connector_requests.retrieve(directory_connector_id)
```